**A colleague insists that thinking eats most of an agent's output tokens. Is that always so?**

Not always. Anthropic's sample inventory agent, which looks up product and supplier records with one tool, gives a counterexample. In one run on Claude Opus 5.5, the first question (whether product MUG-7 sells out before a reorder lands) used 595 output tokens, 99 of them for thinking. The follow-up about MUG-9 used 733 output tokens, 148 for thinking. That is roughly a sixth and a fifth.

Those counts are totals across each turn's requests and come from a single run, so they are a sample and no guarantee. Measure your own agent by summing `output_tokens` and `thinking_tokens` from `usage` per turn.